**Threads Insights - Automations.app: An Overview**

Threads Insights - Automations.app is a plugin listed in the Claude marketplace and made by the developer Automations.app. Its listing describes it as a set of Threads analytics skills, where each skill is a named part of the plugin devoted to one kind of task. The areas it covers are post and account insights, follower growth, audience breakdowns, link attribution, content testing, and organic performance reporting.

In the marketplace, the plugin appears under two categories, Marketing and Websites. Its developer tier is Verified. That label refers to the maker: Verified plugins come from developers whose identity Anthropic has verified, and here that developer is Automations.app.

Six skills make up the plugin, and every name begins with the prefix `threads-`:

1. `threads-account-audit`
2. `threads-api-readiness`
3. `threads-audience-demographics`
4. `threads-content-experiments`
5. `threads-conversation-quality`
6. `threads-discovery-sources`

Several of these names line up with the areas in the listing's description. Audience breakdowns correspond to `threads-audience-demographics`, content testing to `threads-content-experiments`, and account insights to `threads-account-audit`. The remaining three deal with access to analytics through the Threads API, the quality of the conversation that content generates, and the places where users discovered that content. The listing page offers an "Add to Claude" link.